**Context editing and threshold compaction: safe for resent thinking**

Context editing and compaction at a token threshold are Claude API features that change what Claude reads while leaving what you sent alone. The prefix check, which models with preserved thinking such as Claude Opus 5.6 run on resent thinking blocks, compares what you sent. These two features therefore never count as changes. The rule doesn't extend to on-demand compaction, which has its own conditions for kept thinking to stay valid.